MCP Tasks is the right choice, in place of MCP Events, when a Model Context Protocol client is waiting for the result of a long-running operation that it started itself. MCP Events, an extension in Beta, is meant for subscribing to things that happen in upstream systems, such as a new email or a production incident.